Devon recently joined a museum's digital team and has inherited hundreds of recorded curator talks. He knows what he wants done with them, but he would rather describe a task in ordinary sentences than hunt for the right control each time.

The museum hosts its video on Brightcove, so the Brightcove MCP server fits his need. It is the connector behind the Brightcove plugin in the Claude marketplace, and it connects Claude to a user's Brightcove account so that the user can work with video content in plain language. Devon could ask Claude to search for the talks on ceramics or to create a playlist, since searching, creating and updating videos and playlists are among the listed capabilities.

The connection acts as Devon. Sign-in uses OAuth 2.0, and every action runs under his Brightcove account's permissions.